Fallback credit, the Claude Messages API beta (`fallback-credit-2026-07-01`) that lowers the cost of retrying a refused request on another model, lists ten supported models. The Fable models are `claude-fable-5-2`, `claude-fable-5-1` and `claude-fable-5`. The Mythos models are `claude-mythos-5-2` and `claude-mythos-5-1`. From the Opus family it covers `claude-opus-5-6`, `claude-opus-5-5` and `claude-opus-5`, and from the Sonnet family `claude-sonnet-5-6` and `claude-sonnet-5-5`.